**I'm new to this. If Claude collects data from a website, do I need to start a separate Cowork chat to get it turned into a document?**

No, one conversation covers both surfaces. Claude in Chrome, which lets Claude read, click and navigate websites in Chrome, works together with Claude Cowork. The browser is where Claude gathers information and takes actions. It then carries the results back and builds the deliverable in Cowork. For example, you could ask in Cowork for a one-page summary of accounts listed on a web dashboard: the reading happens in Chrome and the summary is put together in Cowork, within the same request. If that dashboard sits behind a login, you need to be signed in already, because Claude can't sign in for you.